Someone told me a Mercado Libre director said they've more or less stopped using spreadsheets because of Claude. Is that a real quote?

It is, with a hedge. Maria Pia Garcia, Strategic Transformation Director at Mercado Libre, said in Anthropic's case study: "I'd almost say we no longer use spreadsheets—everything's automated, and we have dashboards built on Claude all over the place." She added that the company was now "redesigning core processes from scratch, AI-first—things people always dreamed of but thought were impossible."